**Q: When a performance alert fires and people in one region complain about Zoom, how can we tell whether it's their machines or something on the path to Zoom?**

Run Zoom Probe SDK diagnostic tests from the affected geographies while the alert is active. That is the "Incident Response Validation" scenario in the probe-sdk skill of the partner-built Zoom plugin for Claude, found in Anthropic's knowledge-work-plugins repository, and it applies during outage or performance alerts. The purpose of the tests is to distinguish local device failures from Zoom/service-zone path issues. Once you have the results, the skill says to route the incident response according to the network and protocol-specific findings.